For QoS summaries about the users in a Zoom Video SDK session, rather than meeting or webinar participants, the Zoom QSS API offers one endpoint, which takes a `{sessionId}` in its path:

```
GET /videosdk/sessions/{sessionId}/users/qos_summary
```

No other operation carries the Video SDK Sessions tag in the inventory kept by the Zoom plugin for Claude in anthropics/knowledge-work-plugins. The summary reads "List session users QoS Summary", and the operation ID is `sessionUsersQOSSummary`.